**Q: If an agent remembers things between sessions, then one successful injection could keep affecting it long afterward. Have I got that right?**

Yes. Anthropic's "Zero Trust for AI Agents" guide says that AI agents which persist context across sessions can have that memory corrupted, and that malicious instructions implanted in assistant memory can compromise the current session and all future ones. The agent continues serving the attacker's goals long after the initial injection.

The guide covers this under memory and context poisoning. It describes the effect on future reasoning in three ways: the reasoning can become biased, become unsafe, or actively aid data exfiltration.